Before a florist network's order-note summarizer is moved to Claude Haiku 5.5, its operations engineer writes a runbook with a heading that says "If you get stuck." Under it, so far, is only his own phone number.

Claude Platform names four sources of help for a model migration, and each suits a different kind of trouble. Someone unsure about detailed specifications should check the API overview. A person who wants performance comparisons between models should review the Models overview. Anyone looking for updates to the Claude API should read the Claude Platform release notes. For any issue encountered during the migration, support can be contacted. He writes those four lines under the heading and puts the "Claude Haiku 5.5 migration guide" at the top of the runbook as the document for the move itself.